Should a crossword-app studio loosen the reply limit on its Claude Fable 5.1 bug-fixing agent? The answer depends on the tasks, so the studio should test its output cap (the token limit per turn) on its own backlog. On a 100-problem stratified subset of SWE-bench Pro, Fable 5.1 at its default effort solved 94 problems at a 16,384-token cap and 94 at a 64,000-token cap. Those were single runs on August 26, 2026, and they are not comparable to scores on the 482-problem set from which the subset came. Cost data come from a separate set, Anthropic's internal repository tasks. There, Fable 5.1 cost $8 USD per attempt at 16,384 and $13 USD at 64,000, priced as a customer is billed with a 5-minute prompt cache.